String concatenation is how a Python developer planned to assemble the request address for a campsite-reservation assistant, joining a host, a region and some IDs. None of that code is needed.

The assistant runs on Claude Models on Google Cloud (Anthropic managed), the Claude API that Anthropic operates through a Google Cloud project. Its SDK clients, which are in beta, build the endpoint from three values: the project ID, the workspace ID and the location. The endpoint should never be written by hand in SDK code.

```python
from anthropic import AnthropicGoogleCloud

client = AnthropicGoogleCloud(
    project="campsite-assistant",
    workspace_id="wrkspc_...",
)
```

Only two values appear here because the third takes care of itself. The location, read from `ANTHROPIC_GOOGLE_CLOUD_LOCATION`, defaults to `global` and should be left there. From that point the developer calls `client.messages.create(...)` just as with the regular `Anthropic()` client.